# Security review questions: Anthropic's access, credentials, and tokens in self-hosted Claude Managed Agents

Self-hosted Claude Managed Agents is the arrangement in which your organization runs the server, its database, and the sandboxes. Access is requested through your Anthropic account team.

**Can Anthropic log in to our server or read its log?**
No. Anthropic has no remote access to either. Your applications connect to the server, and so do your workers, the programs that run the agent's shell and file tools in sandboxes. The server never opens a connection to a worker.

**Does Anthropic hold a credential that our server would accept?**
It holds none and issues none. An accepted credential has one of three origins: you set or created it, your identity provider issued it, or the server generated it. The token that a worker receives with each piece of work is an example of the third kind.

**Whom does a workload authorization grant identify?**
A grant identifies the agent, not a user. It carries the agent's ID, a tenant ID, and a workspace ID. In the documented setup for grants, the tenant ID and the workspace ID are always `default`. If a `wag` vault credential sets a scope or an authorization server tenant (`aud_tenant`), the grant carries those too.

**Can an access token end up in a session's history?**
Yes. An MCP server can write an access token into an answer, such as a tool result, and the Managed Agents server doesn't always remove it. A token that stays in the answer becomes part of the session history. From there it reaches your inference provider (the service that answers the server's model calls), workers, your database, the database's backups, and anyone who can read the session.